**A conversation at the whiteboard about slow tool loops**

Priya had two Claude API applications running on Claude Fable 5.1, a weather chatbot and a custom coding agent, and she wanted each to request several tools per response.

**Priya:** The agent opens files one at a time. Is the chatbot going to have the same trouble?

**Tomás:** They're different cases. Claude Fable 5.1 may make fewer parallel calls than earlier models, and it shows most in long agent loops where the next reads are only implied. Custom coding agents are on that list, along with computer use and harnesses built on bash and a text editor. Standard function calling, which is what your chatbot does, is unaffected. Give the agent an instruction to batch independent tool calls.

**Priya:** And if I want more parallel calls in general?

**Tomás:** On Claude 4 and later models, put this in the system prompt: "For maximum efficiency, whenever you need to perform multiple independent operations, invoke all relevant tools simultaneously rather than sequentially." A stronger version wrapped in `<use_parallel_tool_calls>` tags is recommended if the default isn't sufficient.

**Priya:** My test message is "What's the weather in Paris? Also check London."

**Tomás:** Rewrite it as "Check the weather in Paris and London simultaneously." Presenting the two lookups as happening together encourages parallel calls.

**Priya:** Can I simply ask for them by name?

**Tomás:** Yes. "Please use parallel tool calls to get the weather for Paris, London, and Tokyo at the same time." All of this wording raises the likelihood, so count the `tool_use` blocks in the responses to see what changed.